Yuki maintains a Claude connector for a language school. She put a token check inside the tool that lists a student's bookings, returning "please sign in" when the token is missing. Students see those words in the chat, but no sign-in button ever appears.

She is attempting lazy authentication, which delays OAuth until a protected tool is called, but her check sits in the wrong layer. Claude starts sign-in only when the HTTP request itself fails with `401 Unauthorized` and a `WWW-Authenticate` header. An MCP tool handler can't produce that response, because once the MCP SDK is running a tool, whatever the handler returns is wrapped in a `200`. Yuki has to move the check into her HTTP handler, where it inspects the parsed JSON-RPC body and sends the `401` before the request reaches the SDK.